"Who checks the fix, if the same AI that wrote it also says it's fine?" A tech lead at a logistics startup raised this before letting her team use machine-written security fixes. Her fallback was to have a senior developer reread every diff cold.

The Claude Security plugin for Claude Code builds a second reader into its patch flow. After you ask for patches for scan findings, and before a patch is delivered, an agent independent of the one that wrote the patch reviews it. This reviewer does two things. It runs your project's tests when it can, and it reads the diff on its own terms, looking for anything new that the patch might introduce.

The words "when it can" matter, since the tests aren't certain to have run. Her team should still put each patch in its own pull request, where it can be reviewed and tested separately.